An approved, daily spend limit increase request is the case shown in the Claude API's example for retrieving such a request. The value `"approved"` sits in `status`, and `"daily"` sits in `period`. The object `{"type": "decision"}` fills `resolution`. Timestamp strings like `"2019-12-27T18:11:19.117Z"` fill `created_at` and `resolved_at`. These are sample values from the 200 response of the beta Get Spend Limit Increase Request endpoint.